**A prompt to install Node.js during setup**

On a freshly imaged laptop, a consultant is setting up Claude in Word and Excel for a retail client that uses Amazon Bedrock. Partway through, he is asked to install Node.js, and he suspects that he picked a wrong option.

The prompt is expected. In the `claude-for-msft-365-install` plugin, which deploys the Claude for M365 add-in on third-party platforms, the Bedrock and Vertex AI paths require Node.js. It is used to generate and validate the add-in manifest, the XML file that configures the add-in. The setup wizard, started inside Claude with `/claude-for-msft-365-install:setup`, checks whether Node.js is present and prompts for installation when it is missing.

He installs Node.js as prompted. For his next client, who uses Google Cloud Vertex AI, the same requirement applies.